### Idle, but with `requires_action`?

*Saw `session.status_idle` in my Claude Managed Agents logs with stop reason `requires_action`. I thought idle meant done, so my Python client shut down there.*

That combination means the session has paused and is waiting on your client, so the turn is still in progress. Read `event.stop_reason.type` on every idle event. If it is `"requires_action"`, keep consuming the stream and handling `agent.custom_tool_use` events. Leave the loop on an idle event only when it carries some other stop reason. A guard on the `case` expresses this:

```python
with client.beta.sessions.events.stream(session.id) as stream:
    for event in stream:
        match event.type:
            case "agent.custom_tool_use":
                ...  # respond according to event.evaluated_permission
            case "session.status_idle" if event.stop_reason.type != "requires_action":
                break
```

An idle event with `requires_action` fails the guard, so iteration continues.